`/add-commerce-flow` is a command in commerce-builder, the Claude Code plugin in the GitHub repository anthropics/commerce-agents. It adds one shopping or merchant flow to an existing commerce agent. In Step 4, "Author starter eval cases", the command tells Claude to write a few cases for that flow into the project's `evals/` directory, written against the user's own catalog ids. The shape of a case is defined in the plugin's commerce-evals skill, and building the full suite is the job of a separate command, `/author-commerce-evals`.